A ski resort's lift-pass agent posts to a staff chat channel before each lookup, yet every post is blank. The code forwards the text of the `thinking` block that precedes a tool call, and on `claude-fable-5-2` that text is an empty string.

Those blocks are progress updates, the notes that Claude writes between tool calls (a beta feature). On the models that support them, thinking `display` defaults to `"omitted"`, and that value leaves update blocks without text. The request never set `display`, so nothing came back to post.

Setting `display: "updates"` along with the beta `thinking-display-updates-2026-08-18` returns the text. The blank posts can still recur now and then, because an update block may be empty whichever `display` value is in use. The forwarding code therefore also needs a check that skips the post entirely when the block's `thinking` field is empty.